# One MCP credential from creation to archive in Claude Managed Agents

This timeline follows a single credential through a vault, the store that supplies secrets to Claude Managed Agents sessions.

**Monday.** Ana, who holds the developer role in the API workspace, creates a vault and adds a credential for an MCP server. She pastes the token with its last character missing. The request succeeds, because credentials of all types are stored as provided and validation does not happen until session runtime.

**Tuesday.** Ben starts a session with Ana's vault attached. He needs no grant from her. Vaults are workspace-scoped, and any member with the developer role or above may create them, attach them and read their metadata, though not their secrets.

**Tuesday, minutes later.** The session uses the truncated token, and an authentication error is emitted. The session is not blocked and keeps going. Ben learns of the problem by reading the emitted error, since nothing stopped to alert him. An invalid credential can also show up as a downstream error.

**Wednesday.** Ana updates the secret value with the full token, and a new session authenticates.

**A month later.** The MCP server moves to a new address. Ana cannot edit `mcp_server_url`, one of four immutable fields along with `secret_name`, `token_endpoint` and `client_id`. She archives the credential, which purges its secret and frees its key, and creates a new credential with the new URL. Remembering Monday, she treats the successful create as unproven and runs a session against the server before relying on it.